An open-source maintainer, Thandiwe, wants contributors to be asked before Claude sends text from their computer to a session somewhere else. One contributor worries about the reverse: could a cloned repository quietly switch that question off?

The Claude Code setting involved is `isolatePeerMachines`, which requires approval before Claude's `SendMessage` tool reaches a session beyond this machine. Thandiwe commits it in the project's `.claude/settings.json`:

```json
{
  "isolatePeerMachines": true
}
```

A checked-in `.claude/settings.json` can turn the approval requirement on but not off, so a repository can't use that file to remove it. The file's `true` isn't final, though. The `--settings` flag or another higher-precedence settings source can override it, so a contributor who launches Claude Code with such a source may not be asked.